# How cma-dispatcher turns queued work into sandbox pods

`cma-dispatcher` connects a Claude Managed Agents (CMA) environment to a Kubernetes cluster. One instance runs per CMA environment per Kubernetes namespace. It polls the environment's work queue using the environment key and gives every session a sandbox pod of its own through Kubernetes Agent Sandbox. The pod then receives the work item's secret payload, which embeds the session-scoped token. The dispatcher acks the work item only once the pod has collected it.

Credentials are divided deliberately. The environment key is held by the dispatcher and by nothing else, and the `worker` container of a sandbox pod holds nothing that the dispatcher would accept.

Before a pod collects its work it has to prove its identity. The `-claim-mode` flag picks the mechanism, along with the way the session obtains its Sandbox.

**The claim path (`sandbox_claim`).** The dispatcher creates a SandboxClaim, which takes a Sandbox from the warm pool. The pod presents a projected service-account token, and the dispatcher checks it with a Kubernetes TokenReview. This is the default mode, except under `agents.x-k8s.io` version `v1alpha1`, which refuses it and defaults to `direct`.

**The direct path (`direct`).** No claim is involved: the dispatcher creates the Sandbox itself. It writes a fresh per-sandbox nonce to a Secret that only the pod's fetch container reads, through an env valueFrom. The pod presents that nonce, and the dispatcher accepts it solely from the address of that sandbox's own Running pod.

The direct path exists for clusters that ban projected tokens in a sandbox. The GKE add-on is such a case. It does serve SandboxClaims, but its admission policy bans every kubelet-issued credential in a sandbox pod, so it needs `direct`.